Where does a freshly written `SKILL.md` directory get sent so that it becomes a custom skill for Claude Managed Agents (beta)? The Files API is the wrong answer, since skill bundles bypass it. Outside Amazon Bedrock, where agents receive skills from folders, the bundle and its supporting files are uploaded directly to the Skills API.